**Ticketing. Does Claude for commerce have anything for it?**

Look at the entertainment example, one of four runnable verticals in the open-source Claude for commerce blueprint. Like the others, it runs a customer storefront and a merchant portal over fictional data.

On the storefront side, it includes timed holds, waitlists, transfers, a venue map, and all-in fee disclosures. The merchant portal covers event pacing, hold releases that add real capacity, and price moves that preserve fees.

As with every write the blueprint's merchant agent proposes, a price move is staged first and is applied only after a person approves it outside the conversation.